To learn how to test a prompt, including building a test dataset, running an evaluation and grading results with a model or with code, a learner in Claude Academy's "Claude with Amazon Bedrock" course goes to the "Prompt evaluations" module, which also lays out a typical eval workflow. Lessons on writing the prompt itself (clarity and directness, specificity, XML tags for structure, and examples) come next, under "Prompt engineering".